**Who actually writes the instructions that a workflow run thread starts with in Claude Managed Agents? I figured it was my client's message being forwarded.**

The workflow writes them. A workflow is a program that the primary thread's agent writes and the server runs, and the first `agent.thread_message_received` event on each of the run's threads is the prompt that program wrote.

Two fields on this event may surprise you. `from_session_thread_id` holds the primary thread's ID, and the API doesn't set `from_agent_name`, so your handler shouldn't require a name there.

Avoid parsing the prompt in client code, because this beta API makes no guarantee about its text. To tell which run a thread belongs to, use the `workflow_run_id` on its `session.thread_created` event.